Zoom workspace asset endpoints carry only `:admin` OAuth scopes in the Zoom plugin's granular-scopes reference, part of Anthropic's knowledge-work-plugins repository. `workspace:read:asset:admin` serves both Get a workspace asset and Get all workspace assets. `workspace:write:asset:admin` serves Create a workspace asset, `workspace:update:asset:admin` serves Edit a workspace asset, and `workspace:delete:asset:admin` serves Delete a workspace asset.